A developer building an invoice-processing service on Claude Platform has three kinds of jobs: tagging line items, reconciling monthly ledgers, and untangling disputed multi-vendor accounts. She wants to spend less time and money on the easy jobs and get the most capability on the hard ones.

On Claude Fable 5, the setting for this is effort, the primary control for the trade-off between intelligence, latency, and cost. Most tasks should start at `high`, which is the level to use as the default. The most capability-sensitive workloads call for `xhigh`, and routine work fits `medium` or `low`.

For her service, tagging line items is routine and can run at `low` or `medium`. Ledger reconciliation stays at `high`. The disputed accounts, where capability matters most, get `xhigh`.